**Step 4 of the launch-review skill: Calibrate severity**

Step 4 of the launch-review skill, part of the product-legal plugin in Anthropic's claude-for-legal GitHub repository, tells Claude to check each finding against the company's risk calibration table. That table lives in `~/.claude/plugins/config/claude-for-legal/product-legal/CLAUDE.md` and records what blocks a launch at that company. A finding that matches a "usually FYI" pattern is noted and does not block. One that matches "usually requires work" gets the work specified, with a timeline estimated from the table. One that matches "usually blocks" is flagged prominently and routed per the escalation table.